**Worked example: tracing the history of a service account in Terraform**

An engineer inherits a Terraform configuration that refers to a service account, a non-human identity in the team's Anthropic organization, and wants to know where it came from and whether it has been archived. The Anthropic Terraform provider (public beta) answers this through its `anthropic_service_account` data source. The engineer supplies `service_account_id`, the only required argument, and reads the results, all of which are read-only strings.

```hcl
variable "service_account_id" {
  type = string
}

data "anthropic_service_account" "inherited" {
  service_account_id = var.service_account_id
}

output "history" {
  value = {
    created_at          = data.anthropic_service_account.inherited.created_at
    created_by_actor_id = data.anthropic_service_account.inherited.created_by_actor_id
    updated_at          = data.anthropic_service_account.inherited.updated_at
    updated_by_actor_id = data.anthropic_service_account.inherited.updated_by_actor_id
    archived_at         = data.anthropic_service_account.inherited.archived_at
  }
}
```

Each event has a time and an actor. `created_at` pairs with `created_by_actor_id`, `updated_at` (the last update) pairs with `updated_by_actor_id`, and `archived_at` pairs with `archived_by_actor_id`. The three actor attributes hold a tagged ID, `user_` or `svac_`, for whichever actor created, last updated or archived the account.

The archive check is direct. If `archived_at` is set, the service account is archived, and `archived_by_actor_id` identifies the actor that archived it.

Suppose the engineer next asks what a token with `org:admin` scope could do under this identity. According to the data source's documentation, such a token can do only what the service account's roles allow. To review the rules granting `org:admin`, the engineer goes to the Console, where those rules are managed.